**Three roles, three practice profiles in the litigation-legal plugin**

The `cold-start-interview` skill of the litigation-legal plugin, in the GitHub repository anthropics/claude-for-legal, interviews a lawyer and records the answers in a practice profile. Claude writes that profile to the plugin config, using the template at `${CLAUDE_PLUGIN_ROOT}/CLAUDE.md` as the scaffold. Every captured section is filled in, any section the user skipped is left as `[PLACEHOLDER]`, and the footer is dated. Which sections appear depends on the user's role.

| Role | Sections written | Sections left out |
|---|---|---|
| `in-house` | Company profile; Risk calibration with ASC 450 / reserve / board-memo rows; Outside counsel bench; Board/audit committee memo | Fee structure, retainer and contingency, which are omitted or marked N/A |
| `firm-associate` | Case theory, pivot fact, partner review, seed brief | Reserve, board-memo and ASC 450 sections; solo fee and retainer sections |
| `solo` | Caseload, fee structure, client expectations, statute-of-limitations (SOL) tracking, retainer or contingency, office management, plus case theory and seed brief | Reserve, ASC 450, board-memo and settlement-authority-ladder-to-GC sections |

The pivot fact is the fact the case turns on. The seed brief is a prior brief in house style from which Claude learns citation format, structure and tone.

Two differences stand out. The solo profile combines two structures, adding the firm-associate sections on case theory and seed brief to its own. The rules for unused sections also differ: an in-house profile may mark solo-only sections N/A, while a solo profile drops the in-house sections entirely. The skill's reasoning is that those sections are the wrong frame for a solo practice, and that including them as placeholders "adds noise rather than structure."